Suppose an application requires the model to call one named tool by sending `{type: "tool", name: "..."}`, or to call some tool by sending `{type: "any"}`. Pointed at Claude Fable 5.2 or Claude Mythos 5.2, either request gets a 400 error, the same result as on Claude Fable 5.1. The setting involved is tool choice, and on these models it is limited to `{type: "none"}` and the default, `{type: "auto"}`.